# Four mistaken beliefs about adaptive thinking in Go

Adaptive thinking lets Claude reason internally before answering, at a depth it picks itself. These beliefs trip up users of the Anthropic Go SDK.

**"A `ThinkingConfigParamOfAdaptive` function must exist."** The guess is natural, since `ThinkingConfigParamOfEnabled` exists, but the SDK has no such helper. `ThinkingConfigParamUnion` and `ThinkingConfigAdaptiveParam`, both from `anthropic-sdk-go/message.go`, are combined by hand, and `OfAdaptive` wants an address:

```go
adaptive := anthropic.ThinkingConfigAdaptiveParam{}
thinking := anthropic.ThinkingConfigParamUnion{OfAdaptive: &adaptive}
```

**"Without that union, the newest models will not think."** On Claude Opus 5, Claude Opus 5.5, Claude Opus 5.6 and Claude Sonnet 5.6, the adaptive union and an absent `Thinking` field amount to the same request. The belief did hold for Opus 4.7 and Opus 4.8, where an absent field meant no thinking.

**"A blank `ThinkingBlock` means the request is broken."** Fable 5/5.1/5.2, Mythos 5/5.1/5.2, Opus 4.7+ and Sonnet 5+ omit the display of thinking unless asked, so the block's `Thinking` string comes back empty by design. The opt-in is one field:

```go
adaptive := anthropic.ThinkingConfigAdaptiveParam{
    Display: anthropic.ThinkingConfigAdaptiveDisplaySummarized,
}
```

**"Token budgets were removed in the 4.6 generation."** On Opus 4.6 and Sonnet 4.6, `ThinkingConfigParamOfEnabled(budgetTokens)`, which fixes a token budget for thinking, is deprecated and not removed. The opposite conclusion, that budgets remain a good choice there, is also mistaken: adaptive thinking is what both models should use.